# Questions and answers: how Claude Code monitors start and end

A monitor is a background watch run by Claude Code's Monitor tool, following a script's output or a WebSocket feed while the conversation continues.

**Do I always have to ask Claude to start one?**
No. Plugins can declare monitors of their own, which begin automatically when the plugin is active.

**How long does a watch that Claude starts last?**
Five minutes unless a different deadline is set, and never more than 30. A non-interactive run given one prompt with `-p` caps it at 10 minutes.

**Will Claude know that the deadline passed?**
Yes. Claude gets one notice when the watch ends and can start it again if there's still a need.

**How do I stop one early?**
Ask Claude to cancel it. Ending the session also stops it.

**What about monitors that a subagent started?**
They stop along with the subagent when you stop it, which you can do from `/tasks`.

**Can the server end a WebSocket watch?**
It can, in two ways. Closing the socket ends the watch, and Claude receives the close code. Sending a message larger than 1 MiB ends it as well, so pick a filtered feed where one exists.

**Do binary or multi-line messages end it?**
Neither does, within that size limit. A binary message shows up as a placeholder line such as `[binary frame, 512 bytes]`, and a text message counts as a single event however many lines it spans.